`shared_line_group` is the resource in the Zoom Phone OAuth scopes for creating, getting, updating and deleting a shared line group, while listing groups uses `list_shared_line_groups`. The Zoom plugin's granular scopes reference in anthropics/knowledge-work-plugins gives these five scopes, each with an `:admin` or `:master` suffix.

```
Create a shared line group       phone:write:shared_line_group
Get a shared line group          phone:read:shared_line_group
Update a shared line group       phone:update:shared_line_group
Delete a shared line group       phone:delete:shared_line_group
The list of shared line groups   phone:read:list_shared_line_groups
```